**The Manual trigger and later pushes**

Manual is a review trigger in Code Review for Claude Code, the GitHub pull request reviewer on Team and Enterprise plans. Under this trigger, one comment runs exactly one review:

```
@claude review
```

Additional pushes to that pull request are not reviewed automatically. They start triggering reviews only after someone posts this comment:

```
@claude review always
```